**Troubleshooting Claude Code `/goal`: unavailable, not evaluating, or gone quiet**

The `/goal` command keeps Claude working toward a condition, with an evaluator model checking it after each turn. Match your symptom below.

**`/goal` is not available.** The evaluator belongs to the hooks system, so hook controls apply to it. Check these three things:

1. Workspace trust. Claude Code offers `/goal` under the same trust rule that governs hooks in settings files.
2. `disableAllHooks`. If this setting ends up `true` once settings precedence has been applied, `/goal` is unavailable. The resolved value is what counts, so look beyond the file that you edited last.
3. `allowManagedHooksOnly`. When managed settings set it, `/goal` is unavailable as well.

**A turn ended, but no verdict appeared.** Look for a subagent or a background shell command that is still running. Claude Code skips evaluation for any turn that ends with such work in progress. It evaluates again after the next turn that finishes with no background work left, so the goal can stay active until then.

**Claude checked on its background tasks a few times, then stopped checking.** In an interactive session, Claude Code starts turns on its own, called idle check-ins, to have Claude review long-running background tasks. It starts three of them at most for one goal between your prompts. Read the third one: it states that idle check-ins are paused until you send another prompt. Sending a prompt is the fix. If you remember these check-ins continuing without limit, that was the behavior before Claude Code v2.1.246.